**What does `axt-verify` output? Machine-readable?**

Yes, add `--json` and the same report comes out as one JSON object per line. `axt-verify`, Anthropic's verifier for the Access Transparency transparency log (beta), reports:

- your origin, the string that identifies your organization's log
- the tree size and root hash of the checkpoint it verified, a checkpoint being the log's signed commitment to its entries
- the tree size from which the append-only check started
- a count of events for each outcome

Every event gets one of four outcomes: verified, pending, not logged or failed. Verified has a precise meaning. A leaf rebuilt from the event as it was served to you is committed at that event's index in the signed log.